# BigQuery in Claude Desktop on third-party inference: how the connection is built

An organization that runs Claude Desktop on third-party inference can let Claude work with its BigQuery data and other Google data. The link is made through Google's remote MCP servers. The BigQuery one lives at `https://bigquery.googleapis.com/mcp`. An admin configures it in the Enterprise Admin Console with an OAuth client taken from the organization's own Google Cloud project.

## Where the data travels

Each user's device contacts Google directly. Google tokens remain on that device, and Google data does not cross Anthropic's infrastructure. That covers only the path between the device and Google. Anything Claude reads through the server enters the conversation, and the conversation is sent to the organization's inference provider.

## Why a secret is stored

Google's remote MCP servers don't support dynamic client registration, so the admin creates a client ahead of time and supplies it. Google's token endpoint also demands the client secret, even when the client is of the **Desktop app** type. Google does not regard a Desktop-app secret as confidential, which is why the Enterprise Admin Console keeps it alongside the managed MCP server entry.

## What the user does

After the admin's setup reaches the app, each person signs in for themselves. They open **Plugins** in Claude Desktop, find **BigQuery** under **From your organization**, click **Add**, and approve Google's consent screen in the browser. Claude Desktop requests offline access from Google on its own, so the token renews in the background and the user isn't asked to sign in a second time.